A hospital supply distributor runs an inventory assistant that reaches internal servers through an MCP tunnel in Claude Enterprise. The platform engineer sees an expiry date approaching on the credential that the tunnel uses, and wonders whether the connection will simply keep working past it.

It won't. That credential is the connect token. The tunnel client, which is part of the tunnel stack the engineer deployed, reads the connect token at startup and disconnects soon after the token expires.

The fix is a replacement done in a set order. First, every install of the tunnel is switched to a new connect token. Only after that does an Owner revoke the old one. Because the client reads its token at startup, each switch involves starting something new: new pods on Helm, or a second tunnel client on Docker Compose.